`$.fs.read`, `$.fs.write`, `$.http.fetch`, and the `$.process` calls are entries to look for in the `calls:` lines that `claude plugin validate` prints for a Claude Code mod, a plugin that runs code inside Claude Code. `$.fs.read` and `$.fs.write` mean the mod reads or writes files anywhere the user can. `$.http.fetch` means it makes network requests. `$.process.run`, `$.process.spawn`, and `$.process.open` mean it starts programs as the user. For a mod that calls `$.process.open`, the line also lists `$.process.spawn`.